A longtime donor hears that a charity she supports has started paying for AI tools, and she wonders what its leader expects to get for the money. One chief executive answered that question in Anthropic's case study on Montgomery County Food Bank in Texas. Scott Burns, its President and CEO, predicted that Claude's biggest impact would be "the ability to do new and impactful things that I wouldn't have been able to do otherwise." He added, "I'm going to be a much better steward of dollars as a result of this capability." This was his forecast, and it followed work already done. Burns had used Claude to benchmark the food bank against peers through Form 990 filings, the financial statements nonprofits publish, a job that would otherwise have required a consulting firm.